**Defining an action for the email agent**

An action in the anthropics/claude-agent-sdk-demos email agent needs a description of itself and its inputs, plus code to run. In a TypeScript file like `agent/custom_scripts/actions/add-expense.ts`, the inputs are declared in `parameterSchema` through `properties` and `required`, beside `id`, `name`, `description` and `icon`. That object is exported as `config` with the type `ActionTemplate`. The code to run receives the parameters and an `ActionContext`, and is exported as the async function `handler`.

```typescript
export async function handler(
  params: {
    amount: number;
    category: string;
    description: string;
    date: string;
    emailId?: string;
  },
  context: ActionContext
): Promise<ActionResult> {
  // ...
}
```